Priya runs a small travel agency and has an assistant agent on Claude Managed Agents that answers booking questions. She wants to change its wording, and her first idea was to create a second agent and swap the IDs in her app.

An existing agent can be changed with the Update Agent endpoint of the Claude API: `POST /v1/agents/{agent_id}`. The `agent_id` path parameter is the unique identifier of the agent to update, for example `agent_011CZkYpogX7uDKUyvBTophP`. The changes go in the JSON body. The endpoint belongs to the beta API and is called with the header `anthropic-beta: managed-agents-2026-04-01`.

The call returns a `BetaManagedAgentsAgent` object, which is the Managed Agents `agent` itself. Priya can read her agent's configuration straight from that response.